The cache diagnostics feature of Claude Platform points to the place where a request's prefix stopped matching the cached one. Its use follows a simple sequence. After making a change that invalidates the prompt cache, such as editing a tool definition or altering `effort`, confirm that cache reads have not dropped. If they have, cache diagnostics locates the divergence. Because the cache matches byte for byte, everything after that location was invalidated.